**Since the Claude button is an anchor, won't the label change color after a visit or underline on hover?**

The button's own CSS is written to prevent both. For the Claude Platform OAuth (beta) sign-in and Linked billing buttons, one rule holds the text color and removes decoration in every link state, and hovering changes the background:

```css
.claude-button,
.claude-button:link,
.claude-button:visited,
.claude-button:hover,
.claude-button:focus,
.claude-button:active {
  color: var(--claude-button-text);
  text-decoration: none;
}
.claude-button:hover {
  background: var(--claude-button-fill-hover);
}
```

The words are set in the system's sans-serif font at weight 500, 14 pixels by default. If a visited color or underline appears anyway, check for a rule in your own style sheet that overrides the button, and make it skip the `claude-button` class.